# Code review: a Postgres-backed follow-up script (Claude Agent SDK for TypeScript)

The submitted script uses `PostgresSessionStore`, a reference adapter copied from the SDK's examples (it is not an npm package and is not maintained as production code). It is meant to pick up an earlier session.

```typescript
const pool = new Pool({ connectionString: process.env.DATABASE_URL })
const store = new PostgresSessionStore({ pool })

for await (const message of query({
  prompt: 'Continue where we left off',
  options: { sessionStore: store },
})) {
  console.log(message.result)
}
```

**Comment 1: create the table first.** Building the store from a `pg` pool is right, but `ensureSchema()` is missing. It is an idempotent `CREATE TABLE IF NOT EXISTS`, and it belongs before `query()`. The adapter's table is `claude_session_entries`, with one row per transcript entry: `id BIGSERIAL PRIMARY KEY`, `project_key TEXT NOT NULL`, `session_id TEXT NOT NULL`, `subpath TEXT` (NULL for the main transcript), `entry JSONB NOT NULL` and `created_at TIMESTAMPTZ NOT NULL DEFAULT NOW()`. Within one `(project_key, session_id, subpath)` key, `id` gives the order, and `claude_session_entries_key_idx` indexes `(project_key, session_id, subpath, id)`.

**Comment 2: name the session to resume.** Resuming takes the store plus the earlier session's ID in `resume`. The S3 and Redis reference adapters work identically.

**Comment 3: filter the messages.** Print `message.result` only when `message.type` is `'result'` and `message.subtype` is `'success'`.

Revised version:

```typescript
import { Pool } from 'pg'
import { query } from '@anthropic-ai/claude-agent-sdk'
import { PostgresSessionStore } from './PostgresSessionStore.js'

const pool = new Pool({ connectionString: process.env.DATABASE_URL })
const store = new PostgresSessionStore({ pool })
await store.ensureSchema()

for await (const message of query({
  prompt: 'Continue where we left off',
  options: { sessionStore: store, resume: 'previous-session-id' },
})) {
  if (message.type === 'result' && message.subtype === 'success') {
    console.log(message.result)
  }
}
```